# Briefing: metric definitions in the report-builder sample specs

The report-builder skill, part of Anthropic's Small Business plugin, writes each metric in a report spec (its saved definition of a report) on one line:

```
<name>  =  <formula>  [source]
```

The bracket names the system or file that supplies the data. Every metric must have one, since a metric without it cannot be reproduced by anyone next month.

**Accounting metrics from QuickBooks.** The sample weekly operating report defines three:

```
Sales          =  sum of invoice totals, excluding tax   [QuickBooks]
AR aging       =  open invoices bucketed 0-30 / 31-60 / 61+ days past due   [QuickBooks]
Labor percent  =  payroll expense / net revenue          [QuickBooks]
```

Tax is left out of sales. AR (accounts receivable) aging uses three buckets of days past due: 0-30, 31-60 and 61+. Labor percent has net revenue as its denominator.

**Pipeline metrics from HubSpot.** The sample monthly pipeline report includes these two:

```
Win rate          =  deals won / deals resolved             [HubSpot]
Weighted pipeline =  sum of (deal value x stage probability) [HubSpot]
```

Win rate divides deals won by deals resolved. Weighted pipeline multiplies each deal's value by its stage probability and adds up the results.

**One metric that crosses systems.** That same pipeline report goes outside HubSpot, the CRM (customer relationship management system), for a single line:

```
Revenue realized  =  invoices paid in period                [QuickBooks]
```

Taking this figure from the books is deliberate. The sample treats deal values in the CRM as forecasts and invoices as facts, so QuickBooks supplies the revenue actually realized.